**A blocked network or unsupported architecture stops the Claude Desktop `.deb` download**

Anthropic's repository publishes the Claude desktop app for Linux (beta) for two architectures only, `amd64` and `arm64`, and serves it from `downloads.claude.ai`. On a machine where `dpkg --print-architecture` prints anything else, or on a network that blocks that host, the download command's search of the repository index can come back without a package path. The `curl` download then fails with `Remote file name has no length`. Checking network access to the host and the printed architecture covers both causes.